**I'm new to all this and came across something called Udemy Business MCP in the Claude marketplace. What is it supposed to do?**

According to Udemy's listing in the Claude plugin marketplace, Udemy Business MCP brings Udemy's skills development platform directly into the AI tools that a person uses. Udemy describes that platform as comprehensive and AI-powered, in these words: "Udemy Business MCP brings our comprehensive AI-powered skills development platform directly into your AI tools." That description is Udemy's own claim about its product. Udemy Business MCP is the name Udemy gives to the Udemy Business plugin, which can be added to Claude and carries the tagline "Search and explore skill-building resources."